**A loop that handles only `agent.custom_tool_use`: three shortfalls**

A stream loop for Claude Managed Agents (beta) that matches `agent.custom_tool_use` events and branches on `evaluated_permission` (run on `allow`, confirm and then run on `ask`) falls short in three ways. It has no handling for dropped streams or restarts. It still runs a tool whose call closed while someone was approving it, for example after an interrupt or another client's denial. It also never answers confirmations for built-in or MCP tools, whose calls arrive as `agent.tool_use` and `agent.mcp_tool_use` events.